Throw it away or pass it along? That is the choice facing a concert-seating app's developer when a worker's long write-up on the seat-allocation code runs out of output room. Discarding wastes useful text, while forwarding it silently makes a partial answer look complete.

Anthropic's orchestration mode example (Claude API, Python SDK, `claude-opus-5-6`) keeps the text and labels it. Each subagent, a parallel worker with one subtask, requests `max_tokens=64000`. If a response ends with `stop_reason` equal to `max_tokens`, the loop returns the partial text with a warning attached:

```python
text = "".join(
    block.text for block in response.content if block.type == "text"
)
if response.stop_reason == "max_tokens":
    text += "\n\n(warning: subagent response was truncated at max_tokens)"
return text
```

The caller receives whatever was written and can see from the last line that it was cut off.